Dana manages a fleet of Macs for a design agency and distributes Claude Code configuration through device profiles. On December 9 she added two cleanup-period values to the profile, nested with other options, and after the next update they had no effect.

The placement is the problem. Claude Code 2.1.345 (December 10, 2026) changed macOS managed preferences profiles so that `cleanupPeriodDays` and `desktopSessionCleanupPeriodDays` under `Settings` are ignored again, as they were before 2.1.341. Version 2.1.341 had shipped on December 9, 2026, which explains why her arrangement briefly looked valid. The fix is to set both keys outside `Settings` in the profile. Dana should edit the profile, move `cleanupPeriodDays` and `desktopSessionCleanupPeriodDays` out of `Settings`, and distribute it again.